**Why auto-compaction moved from about 934K to about 967K tokens**

About 967K tokens became the point at which Claude Code automatically compacted Sonnet 5 sessions on the 1M window, where the earlier point had been roughly 934K. The shift came with release 2.1.247 (August 26, 2026), which set the default auto-compact window of Sonnet 5 to its entire 1M context.